**Timeline of one custom tool call that needs permission in Claude Managed Agents**

Consider a Claude Managed Agents session whose agent calls a custom tool, one that the client application runs, to reorder warehouse stock. The call evaluates to `ask`, and the steps below follow it through a TypeScript client.

1. **The request appears.** The stream delivers `agent.custom_tool_use` with `evaluated_permission === 'ask'`.
2. **The session waits.** Normally it goes idle until a decision arrives. If the tool is async, the wait applies to this call alone and an idle event might never be emitted.
3. **The client decides.** The choice comes from a function that the developer writes, here `approve()`. It can ask a stock manager or apply a rule such as a quantity limit. If the client is running unattended, it should deny.
4. **The client answers.** It sends `user.tool_confirmation` with `tool_use_id`, a `result` of `'allow'` or `'deny'`, and optionally `deny_message`, which belongs only with `'deny'`.

```ts
const ok = await approve(event)
await client.beta.sessions.events.send(session.id, {
  events: [ok
    ? { type: 'user.tool_confirmation', tool_use_id: event.id, result: 'allow' }
    : {
        type: 'user.tool_confirmation',
        tool_use_id: event.id,
        result: 'deny',
        deny_message: 'The quantity is above the weekly reorder limit.',
      }],
})
```

5. **If denied,** the `deny_message` text is surfaced back to the agent, which tells the model why the reorder was refused.
6. **If allowed,** the client still has to run the reorder tool itself.

A second pending call with `ask` goes through the same steps and gets a `user.tool_confirmation` of its own.